**`A result arrived.` and Claude Fable 5**

`A result arrived.` is recommended text for answering a wait call, the `wait` tool call Claude makes while async tool calls run on the Claude API. Recommended wait-answer text raises the odds that the application receives Claude's reply or report, as does a tool that sends the user a message. Neither is a guarantee, because Claude can still write text and then call `wait`. On Claude Fable 5 the recommended text helps less than on the other models.